`review-responses/` is the prefix for a customer's responses in a customer-held Amazon S3 bucket under Enterprise Frontier Safeguards (EFS) on Claude Platform. Anthropic's review role treats it as read-only: `s3:GetObject` lets it fetch a response and `s3:ListBucket` lets it list the prefix, but it cannot write, change or delete anything there. Access narrows further for a session whose source identity (the label that names the session's job) is `anthropic-efs-review-removal`. Such a session can neither read nor list the responses.